Chinedu Costa has built a weather-data tool server in TypeScript that talks over standard input and output. Now he needs a small program that starts it and connects as a client, so he can test it automatically, and he isn't sure which packages supply that side.

With v2 of the MCP TypeScript SDK, the client half comes from `@modelcontextprotocol/client`. `Client` is imported from the package root, while `StdioClientTransport` (which launches the server as a child process and speaks to it over stdio) and `getDefaultEnvironment` come from the `/stdio` subpath. Chinedu creates the client with a name and version, then connects it to the built entry point:

```typescript
import { Client } from "@modelcontextprotocol/client";
import { getDefaultEnvironment, StdioClientTransport } from "@modelcontextprotocol/client/stdio";

const client = new Client({ name: "smoke-test", version: "1.0.0" });
await client.connect(
  new StdioClientTransport({
    command: "node",
    args: ["dist/index.js"],
    env: { ...getDefaultEnvironment(), EXAMPLE_API_KEY: process.env.EXAMPLE_API_KEY ?? "" }
  })
);
```